Calling `subscribeWithView(hwnd, aspect, resolution)` safely in the Zoom Video SDK for Windows requires knowing that the canvas exists. An app first saves the `IZoomVideoSDKCanvas*` returned by `user->GetVideoCanvas()` and wraps the subscription in a test of that pointer. The Zoom plugin in Anthropic's knowledge-work-plugins repository uses this case to illustrate its rule of checking SDK objects for `nullptr` before use.

```cpp
if (canvas) {
    canvas->subscribeWithView(hwnd, aspect, resolution);
}
```